**`drop_block_probe.py` and `prefix_diff.py`: sharing rules**

`drop_block_probe.py` replays captured conversations against the first-party Claude API, and `prefix_diff.py` compares consecutive captured requests. Both help diagnose preserved thinking on models such as Claude Haiku 5.5, yet their outputs need different treatment. The probe's `--json` output may be passed along once you have searched it for any part of your key or token. The diff script's output may not, since its attribution lines quote the content that changed.